`claude-community` is the community plugin marketplace for Claude Code, a catalog of plugins kept in the `anthropics/claude-plugins-community` repository on GitHub. It is deprecated. Plugins that you installed from `claude-community` may stop loading, so a plugin you want to keep using should be replaced with a copy from claude.ai, the official `claude-plugins-official` marketplace, or its author's marketplace.